**`span.model_request_end` and unfinished previews**

`span.model_request_end` is the terminal event of a model request on the Stream Session Thread Events stream for Claude Managed Agents (beta) on Amazon Bedrock. It matters when previews are enabled through the `event_deltas[]` query parameter, which sends streaming deltas before an event arrives. If a model request ends early because of an error or an interrupt, no final event is produced, and `span.model_request_end` is what closes the open preview.